**Listing up to 100 HubSpot records, and creating one**

One hundred is the highest `limit` that a HubSpot CRM list request accepts. Such a request can also carry `after`, `archived`, `propertiesWithHistory`, a comma-separated `properties` value, and `associations` given as comma-separated object types. To add a new record instead, a caller sends the body `{properties, associations?}`, in which `associations` is optional. The hubspot-api skill in Anthropic's claude-tag-plugins repository gives these two operations as `GET /crm/v3/objects/{type}` for listing and `POST /crm/v3/objects/{type}` for creating.

```
GET /crm/v3/objects/deals?limit=100&properties=dealname,amount&associations=contacts,companies
```